A code-migration tool has paused three quarters of the way through converting a large repository because it spent its allowance. The team lead decides this job should simply finish whatever it costs, and the developer considers entering an absurdly large limit.

Claude Managed Agents (beta) has a direct way to drop the cap. A session budget, the hard spend ceiling on a session, is removed entirely by updating the session with `"budget": null`. The Python SDK expresses that as `None`:

```python
unbudgeted_session = client.beta.sessions.update(session.id, budget=None)
print(unbudgeted_session.budget)  # None
```

The migration work that the budget paused resumes. The update also produces a `session.updated` event whose `budget` is `null`, which the tool can read as confirmation that the ceiling is gone. Removal cannot be reversed, so this session can never be given a budget again.